# Code review: a client's webhook subscription for MCP events

The change under review adds webhook delivery as defined in SEP-3415, the MCP Events Extension (created 2026-10-05, status Final, a record of the design as accepted). It sends `events/subscribe` over an unauthenticated session with these fields, where the event name and arguments are examples:

```json
{
  "name": "incident.created",
  "arguments": { "service": "checkout" },
  "delivery": { "url": "http://hooks.example.com/mcp" }
}
```

The commit message says the client also generates and stores a UUID for each subscription to avoid duplicates.

**1. Blocking: the callback uses `http`.** Webhook callbacks MUST be `https`. Without TLS, event payloads and the `delivery.secret` of the subscribe request would travel in cleartext.

**2. Blocking: `delivery.secret` is missing.** The server will not hand one back. The client supplies it, it is REQUIRED, and each subscription has its own. That arrangement removes the post-subscribe write-back race of server-generated per-subscription secrets and the separate registration step of per-endpoint secrets.

**3. Blocking: no authentication.** Webhook subscriptions need an authenticated principal, the same MCP principal used to authorize tools. The principal keeps a subscription's identity from being guessed by other tenants; otherwise anyone could unsubscribe a tenant or rotate its secret.

**4. Remove the UUID.** A subscription is identified by `(principal, delivery.url, name, arguments)`, so repeating the call is naturally idempotent and the client has nothing to generate or persist as an identifier. The `id` that the server derives is a routing handle only, not a capability.

Corrected fields, to be sent as an authenticated principal:

```json
{
  "name": "incident.created",
  "arguments": { "service": "checkout" },
  "delivery": {
    "url": "https://hooks.example.com/mcp",
    "secret": "whsec_..."
  }
}
```